**Fresh data is always better, right? I'm planning to turn off caching for every web fetch Claude makes.**

I'd advise against making that your default. Setting `"use_cache": false` on the Claude API's web fetch tool does get fresh content instead of a cached copy, but skipping the cache adds latency.

Reserve it for two situations: the user has explicitly asked for up-to-date content, or the source being fetched changes rapidly. For other fetches, leave `use_cache` at its default of `true`. When you do need the bypass, the parameter requires `web_fetch_20260309` or a later version:

```json
{"type": "web_fetch_20260309", "name": "web_fetch", "use_cache": false}
```